**Isn't shared state only for research-style agent collaboration, with the message bus covering everything else that's complex?**

Shared state has a wider role than that in the summary table of Anthropic's April 10, 2026 post on multi-agent coordination patterns. The table lists Shared State, a store that all agents read and write directly, against two situations: collaborative research in which agents share discoveries, and systems where no single point of failure is required. Message Bus, the layer where agents publish and subscribe to events, has one specific row of its own: an event-driven pipeline with a growing agent ecosystem. It is not listed as a catch-all for complex work.